**Troubleshooting Claude Academy: wrong account or missing organization access**

Claude Academy, Anthropic's learning site, signs you in by having you authorize with a Claude account at claude.ai. These three problems concern which account or organization it connects to.

**Symptom: Academy connected to a different account than you intended.**
When you have several Claude accounts or organizations, Academy picks up the one that is signed in at claude.ai as you authorize. Sign out of claude.ai, sign in again with the right account, and repeat the Academy sign-in.

**Symptom: you used your company's SSO (single sign-on), but Academy shows your personal account.**
Learning is linked to the Claude account, and the organization inside it, that was active during authorization. If the personal account was active, your enrollments were recorded on it. For learning to be attributed to your company from now on, sign out of claude.ai, sign back in through the company's SSO, and re-authorize Academy. This doesn't relocate earlier work: enrollments and progress on the personal account remain there.

You can move those earlier courses only if the personal account uses the same email address as your company sign-in. In that case, sign in with your organization and move them from Your learning or from the course's page. Between Claude accounts with different email addresses, courses can't be moved.

**Symptom: Academy says you haven't been added to your organization yet.**
Your Claude account isn't attached to your organization's Academy access, and you can't fix that from Academy. Ask your organization's Claude admin to add you. After the admin has done so, sign out of claude.ai, sign back in, and re-authorize Academy.